Two browser tabs are open in a price-comparison tool that Lorenzo built for a bicycle shop: one shows a supplier's catalog, the other a competitor's site. Some logged actions name a tab and others do not, and he wants to know where the unnamed ones went.

They went to the active tab. In the browser toolset of the beta Messages API on the Claude platform, actions such as `scroll`, `scroll_to` and `get_page_text` take an optional `tab_id` that names the tab to act on. When it is omitted, the action defaults to whichever tab is active.

A `get_page_text` input that reads the active tab can be empty:

```json
{}
```

To read the competitor's tab specifically, the input names it, here with an example identifier:

```json
{"tab_id": "tab-2"}
```

The field's type is an optional string or null.